`poller.Next()` drives the Go drain loop for a Claude Managed Agents self-hosted worker woken by a webhook. The Go SDK offers no `RunOne` convenience, so the program advances the work poller itself and calls the handler once per claimed `item`:

```go
worker.HandleItem(ctx, environments.HandleItemOptions{
    WorkID:         item.ID,
    EnvironmentID:  item.EnvironmentID,
    SessionID:      item.Data.ID,
    EnvironmentKey: environmentKey,
    WorkSecret:     item.Secret,
})
```

The loop runs in a goroutine off `context.Background()`, outside the HTTP handler, and the process must stay up until the loop finishes.